**Which Claude Tag API call converts a `cagt_` ID into a Slack channel ID?**

None does. The `cagt_` value is the agent ID, which Activity Feed events use to identify a Slack channel or workspace, and no response of the Claude Tag API (beta, Claude Enterprise only) holds it.

The link to Slack lives in the feed. Find the `ccr_agent_slack_binding_created` event whose `agent_id` matches your ID, then read Slack's own IDs from `slack_team_id` and `slack_channel_id`. For a workspace, `slack_channel_id` is empty.

This works only if the feed recorded that binding event. A channel set up before the Compliance API was first turned on, or while it was off, has no such event to look up.